**Reading and addressing skills with the 2.x SDK**

Code that inspects a skill object under Anthropic SDK 2.x finds two exposed fields, `display_name` and `latest_version_id`, and code that refers to a particular skill version does so by its `id`. This is how the CLAUDE.md of the Skills cookbook in anthropics/claude-cookbooks describes the 2.x behavior. By the same account, the Skills and Files APIs have reached general availability in that release line, where they are reached as `client.skills` and `client.files`.